**We've agreed on our governance approach for Claude Enterprise. Where do I go to configure it? Is it scattered across several places?**

Head to Organization settings. Four things live there: the create-and-share settings for customizations such as skills and plugins, code execution, projects sharing, and organization instructions. Projects sharing decides whether and how widely a member's project can be shared, and organization instructions are standing guidance included in members' conversations with Claude on the surfaces that support it. The code execution setting is called Cloud code execution and file creation, though some consoles still label it Code execution and file creation. It must be on, along with Skills, before members can use a skill.